Yusuf writes a chess study board as an MCP App and wants Claude to move pieces for students. His script connects to Claude first and adds the move action afterward. It stops with `Client does not support tool capability`.

The move action is an app tool, registered in a view, which is one rendered instance of the app's UI in Claude. The MCP Apps SDK throws this error on an `App` that declared no `tools` capability, in two cases:

- The view calls `app.registerTool` for the first time after `connect()`.
- The view sets `onlisttools` or `oncalltool`.

The full message ends with `(required for tools/call)` or `(required for tools/list)`.

Yusuf hit the first case. He can register the tool before `connect()`, or pass `{ tools: { listChanged: true } }` as the second argument to the `App` constructor.